**Starting fewer billed classifier runs in Claude Approvals**

Merging small changes to a custom classifier one at a time can multiply its cost in Claude Approvals (public beta on Team and Enterprise plans). Every merged edit causes a fresh, billed run on each open pull request the next time that pull request is evaluated. The way to keep the run count down is to gather the changes into a single pull request that covers both of the classifier's files, `def.yml` and `prompt.md`.